Sofia maintains internal tooling for a data engineering group. She has built several Claude Code plugins and currently passes them around as zip files in chat. She would prefer a shared catalog kept in a repository on the company's self-managed GitHub instance, where the rest of the code is.

A plugin marketplace fits this need, and Claude Code supports marketplaces hosted on a GitHub Enterprise Server (GHES) instance. GHES support is available for Team and Enterprise plans.

There is one caution: credential requirements for a GHES-hosted marketplace differ by surface, that is, by where the marketplace is being used. Sofia should not assume that what grants access on one surface also applies on another. She needs to check the credential requirements for each surface her colleagues use before she announces the marketplace.